**Content rules in the Zoom plugin's skill format guidelines**

The Zoom plugin's skill format guidelines, found in `partner-built/zoom-plugin/CONTRIBUTING.md` of anthropics/knowledge-work-plugins, make three requests about what a skill contains. Contributors should include code examples, meaning real, working code that developers can use. They should document gotchas, which the guide describes as common mistakes and limitations. They should also link to official sources, with a preference for Zoom documentation.